Two colleagues at a consulting firm heard about an app in which Claude reaches out first, and both assumed they would have to queue for early access. One of them, Oliver, works in London, and he wants to know whether he can use it yet.

The app is Claude Duet, Anthropic's proactive agent for work. Anthropic announced that Claude Duet had left research preview and become available in more than 150 countries, with no waitlist. The eligible plans are Pro, Max, Ultra, and Team. His colleague therefore needs one of those four plans and a supported country, and does not need to queue. Oliver's own answer is different, because the UK was not part of that release. Anthropic said it was working to bring Claude Duet to the EEA (European Economic Area), the UK, and Switzerland next.